A head of demand generation at a payroll company suspects that his team's routines are weak, but he has nothing to compare them against. Before he changes anything, he wants to know how a well-run version of his function operates and which numbers it tracks.

The Kowalah plugin, listed in the Claude marketplace for marketing team leaders, is described as addressing this. Its listing says a leader can "Start from a reference process for your function, with KPIs and sourced benchmarks, so you can see what good looks like." Three things come together in that claim: a model process for the function, KPIs (key performance indicators, the measures used to judge results), and benchmarks whose sources are given. The stated purpose is comparison, so he begins from a picture of good practice instead of a blank page.